The ic-memo skill in Anthropic's anthropics/financial-services repository produces its investment committee memo as a Word document (.docx) with professional formatting by default. Markdown is the alternative for quick review. The skill tells Claude to include tables for financials and returns rather than prose alone, and to use the firm's standard memo template if the user provides one.